At the far ends of a parameter range, CAD geometry often breaks. A fillet radius may be too large for the edge length available, or a wall may get thin enough to intersect a rib, leaving self-intersecting geometry or a feature that will not rebuild. Such outcomes are routine when generating variants, so one of them does not abort the batch. Counting regeneration failures as expected events rather than bugs is the stance of design-space-explore, a skill in Anthropic's Claude for Manufacturing plugin.